**Why some Microsoft 365 tools are missing for an Outlook.com or Hotmail login**

Someone on a Free, Pro, Max, or Ultra plan who connects an Outlook.com, Hotmail, Live, or MSN account to Claude won't find any Teams tools. Six individual tools are absent as well: `outlook_set_vacation`, `outlook_create_filter`, `outlook_delete_filter`, `outlook_find_available_time`, `find_meeting_availability`, and `chat_message_search`. The reason is the account type. Claude's Microsoft 365 connector treats these as personal Microsoft accounts, which get the connector's tool set minus those exclusions.